An IT administrator at an architecture practice notices that people writing email see spreadsheet skills, while people building slides scroll past letter templates. She wants each Office app to offer only what suits it.

The practice runs Claude for M365 on a third-party platform with a bootstrap endpoint, the service that returns admin-provisioned skills in a `skills` array. That endpoint can tell which app is calling, because every bootstrap call carries an `X-Claude-User-Agent` header. Its value starts with one of these:

```text
claude-word
claude-excel
claude-powerpoint
claude-outlook
```

Her endpoint should check how the header value begins and return a list chosen for that app, such as modelling skills for `claude-excel` and mail skills for `claude-outlook`. The add-in keeps only the first 200 skill names of each response, so separate lists also help her stay within that limit.